`client.organization.workspaces.members.add` grants a user access to one workspace through the Claude Admin API. In the Python SDK, the `wrkspc_...` ID goes first as a positional argument, followed by the keywords `user_id` and `workspace_role`. The response is a member object with `user_id` and `workspace_role`. A Claude Console organization makes this call with an access token from `ANTHROPIC_AUTH_TOKEN`, and `ANTHROPIC_API_KEY` must be unset, since the SDK sends the key when both are set.

```python
client = anthropic.Anthropic()

member = client.organization.workspaces.members.add(
    "wrkspc_01JwQvzr7rXLA5AGx3HKfFUJ",
    user_id="user_01WxYzAbCdEfGhJkMnPqRsTu",
    workspace_role="workspace_developer",
)

print(f"user_id: {member.user_id}")
print(f"workspace_role: {member.workspace_role}")
```